Teaching AI Fluency, a course on Claude Academy, covers how to assess AI Fluency in students. Instructors learn to apply three kinds of assessment strategy: outcome-based, process-based, and reflection-based. They also learn to create rubrics that capture the 4D competencies. This material comes in the lesson that follows the third one, "The Description-Discernment loop".